**Q: If I tweak the EDGAR analyst's prompt and re-run `ant apply`, I'll end up with a second, duplicate agent, won't I?**

No. In the Archil EDGAR demo of anthropics/claude-quickstarts, editing `agents/edgar-analyst.md` and running `ant apply` again publishes a new version of the same agent. That works because `claude-lock.json`, where the first `ant apply .` records the IDs of the environment and agent, remembers which resources these files became.

The lock file is handled differently depending on where you work. The claude-quickstarts repository ignores `claude-lock.json`, since every reader creates their own resources. For a project of your own, the demo's README says to commit the file.